# Troubleshooting SSE streams on MCP Streamable HTTP

These entries apply to Model Context Protocol (MCP) servers and clients that use Streamable HTTP, revision 2026-07-28. SSE stands for Server-Sent Events, the `text/event-stream` response format.

## Events arrive late or in clumps

A reverse proxy such as nginx may be accumulating messages before passing them on, which adds latency and can break real-time delivery. A server should include this response header when it initiates an SSE stream, which tells the proxy to disable response buffering:

```http
X-Accel-Buffering: no
```

## A quiet stream gets disconnected

Intermediaries or client idle timeouts can close a connection when no notifications flow for a while. On long-lived streams, and especially on the `subscriptions/listen` response stream, servers are encouraged to emit an SSE comment line periodically. A comment line starts with a colon, as in `:\r\n`. If the client logs parse errors on those lines, the client has the bug, since it must ignore them.

## Progress never appears on the listen stream

That is expected. The stream returned by `subscriptions/listen` stays open and delivers the change notifications the client opted in to, such as `notifications/tools/list_changed` or `notifications/resources/updated`. Request-scoped messages like `notifications/progress` and `notifications/message` travel only on the response stream of the request they relate to.

## A request's stream carries unrelated notifications or stays open

A server may send notifications ahead of the final response, but each one must relate to the client request that opened the stream. The final JSON-RPC response should terminate that stream.